**Stopping an old approval from covering new commits**

New commits on a GitHub pull request can end up covered by an approval given to an earlier commit, because GitHub may keep counting a review that hasn't been dismissed. This applies to the approving review Claude leaves through Claude Approvals. The dismissal request that Approvals normally sends while evaluating the following push can be refused by GitHub. Either of two GitHub settings addresses this on branches with required approvals: **Require approval of the most recent reviewable push** or **Dismiss stale pull request approvals when new commits are pushed**.